**When a subagent saves money and when it hurts judgment**

Subagent delegation is the cost lever for a Claude API workflow in which one self-contained step produces bulky intermediate results. The step is handed off, and the subagent may optionally run on a cheaper model. The limit concerns the deciding model, the one that makes the final judgment. If it needs the intermediate context in order to judge well, the step should not be delegated.